As its first step, called Scope, `/claude-api preserved-thinking-migration` checks whether your integration is affected by preserved thinking, the rule that a `thinking` block stays valid only while the `system` prompt, `tools`, and earlier messages are unchanged. This `claude-api` skill subcommand then sends three test requests to confirm that the Claude API reports a deliberate edit. They are real Messages API requests billed at the model's normal rates, and the skill states the cost and asks for your approval before sending.